Total dollars committed is the first thing an owner sees, as the lead stat tile of an HTML page in the house style. The page also holds one row per SKU, or stock item, giving velocity, stockout date and reorder size in tabular-nums, with a pill marking whatever is already inbound. The purchase orders and any import file accompany the page as working files and do not count as second deliverables. This layout is the default visual artifact of restock, the reordering skill in Anthropic's Small Business plugin.